Verification against a held checkpoint is how the Access Transparency transparency log (beta, Anthropic's Compliance API) exposes tampering. A checkpoint is a signed statement committing to all log entries at that time. The check fails when an event committed to the log has since been deleted or rewritten there. It fails as well when the customer is served a history that differs from the one served earlier. Since new entries can only be appended, no event can be inserted into history already verified.